**I just added a credential to a vault through the Claude API. What do I get back, and will my secret be echoed in the response?**

The Create a Credential call, `POST /v1/vaults/{vault_id}/credentials`, returns a `BetaManagedAgentsCredential` object, which represents one credential stored in a vault. You can recognize it by `"type": "vault_credential"`, and its unique `id` begins with `vcrd_`, for example `vcrd_011CZkZEMt8gZan2iYPQfSkw`.

Your secret is not echoed. Sensitive fields are never returned in responses, so the object describes the credential without revealing the secret you submitted. The endpoint belongs to the Managed Agents beta, which requests select with the header `anthropic-beta: managed-agents-2026-04-01`.